# Pre-Merge Checklist for Prompt-Assembly Changes on the Claude API

Run through these items before merging anything that alters how requests are built for a Claude agent using prompt caching.

**Breakpoints**
- [ ] If independent conversations share a static prefix, or prefix layers change at different rates, an explicit `cache_control` breakpoint is present. Automatic caching spreads its cost within a single conversation only and can be a pure surcharge alone.
- [ ] Agent loops pair one explicit breakpoint on the static prefix with top-level automatic caching for the tail. One such breakpoint on the system prefix cut cost per task about in half in Anthropic's cookbook example.

**Mid-conversation changes** (each form depends on model availability)
- [ ] New instructions arrive as a `role: "system"` message inside `messages`, leaving `system` untouched.
- [ ] Tool changes use `tool_addition` / `tool_removal` blocks, leaving `tools` untouched.
- [ ] Text that should not persist goes in a turn-scoped reminder using `clear_at`.

**Conversations in flight**
- [ ] Running conversations keep receiving their stored `system` and `tools` bytes, and only new conversations receive the new bytes. This applies even when the diff merely moves content out of those fields.
- [ ] If the harness cannot separate the two, the description states the cost: one cold cache miss per running conversation, plus rejection until thinking blocks are dropped wherever the preserved-thinking check is enforced. That check ties thinking blocks to the conversation that produced them.

**Proof**
- [ ] Usage from a warmed-up loop is attached, since reading the diff proves nothing about hits. `cache_read_input_tokens` far exceeds `input_tokens`, and `cache_creation_input_tokens` is near one turn's size.